Olivia, an IT manager at an events company, wants to read what certifications Anthropic holds before she extends the desktop assistant to more teams. So far she has been piecing together answers from search results and forum posts.

The place to look is the Anthropic Trust Center at https://trust.anthropic.com, which provides Anthropic's certifications and compliance reports. Her company runs Claude Desktop on third-party (3P) mode, where the app routes model inference through a provider that the customer configures, and the Trust Center also holds security architecture, threat-model and data-flow documentation for Claude Desktop and Claude Desktop on 3P. Anthropic's reports are only part of the picture for some setups: with Google Cloud's Agent Platform or Amazon Bedrock, the deployment's compliance posture is determined by the inference provider and the device environment that the company controls.